# Troubleshooting: the Anthropic SDK for PHP isn't working after setup

**Situation.** A PHP application is supposed to call the Claude API through the Anthropic SDK for PHP, but the setup fails or the first request doesn't go through. Work through these checks in order.

**Check 1: the runtime.** PHP 8.1.0 is the lowest version that the SDK supports. Verify the version on the machine that actually runs the code, and upgrade if it is older.

**Check 2: the package.** Confirm that the library was added with Composer under its exact name. The install command is:

```sh
composer require "anthropic-ai/sdk:^1.25.0"
```

**Check 3: the HTTP client.** The SDK depends on having a PSR-18 HTTP client, meaning one that follows the PHP-FIG standard of that number. A project with no such client installed is missing a requirement. Adding Guzzle fills the gap:

```sh
composer require guzzlehttp/guzzle
```

Skip this command when a PSR-18 client is already installed.

**Check 4: the API key.** The client class is `Anthropic\Client`, and the key reaches it through the named argument `apiKey`:

```php
use Anthropic\Client;

$client = new Client(
  apiKey: getenv('ANTHROPIC_API_KEY') ?: 'my-anthropic-api-key'
);
```

In this pattern the key is read from the environment variable `ANTHROPIC_API_KEY`. When that variable is unset or empty, the `?:` operator supplies the placeholder `'my-anthropic-api-key'` instead, and the client is built without your real key. Make sure that the variable is set, with that exact name, in the environment of the PHP process.